**Is the set of files Claude opens from a Skill fixed by the Skill's author? I figured it was the same list on every run.**

The list varies, because the user's request determines which files of an Agent Skill get read. Two PDF requests show the difference.

"Extract the text from this PDF and summarize it" leads Claude to read `pdf-processing/SKILL.md`, the main file of a custom Skill. Form filling isn't involved, so the bundled `FORMS.md` is skipped.

"Fill out this PDF based on what you know about me" takes two reads: `/mnt/skills/pdf/SKILL.md` first, then `/mnt/skills/pdf/forms.md`, which the instructions reference.

Authors choose what to bundle and what `SKILL.md` points to. Files that a task doesn't need stay on the filesystem and cost zero tokens.